**`inferenceBedrockSsoRegion` and network egress**

`inferenceBedrockSsoRegion` sets the IAM Identity Center region for in-app AWS sign-in in Claude Desktop on 3P with Amazon Bedrock. Sign-in and token refresh reach two hosts in that region, which the firewall must allow:

- `oidc.<sso-region>.amazonaws.com`
- `portal.sso.<sso-region>.amazonaws.com`

When the SSO keys are set, both hosts appear automatically in the **Egress** section of the in-app configuration window. The browser step additionally reaches the AWS access portal (`*.awsapps.com`) and, if Identity Center is federated, the external identity provider.